Did the span get through, and if not, what went wrong? After configuring an OpenTelemetry destination, the endpoint and authentication settings that the Claude API uses to deliver spans, you can have the Claude Console answer this. It shows a message that either reports receipt of a test span or describes how delivery failed. You should also check your observability platform for that span, which is called `anthropic.test`. The control that triggers this check is **Send test**, on the destination's page.